**Q: Suppose a client assertion from our Sign in with Claude back end leaks. How much damage can it do, and what expiry should we set?**

Whoever holds the leaked token can use it until it expires, so its lifetime is your exposure window. A client assertion is the signed JWT that your identity provider issues to your back end to prove that a request to `auth.claude.com` comes from your OAuth app. Configure the provider to give these tokens a short lifetime. There is also a ceiling: the lifetime must stay within the issuer's maximum lifetime, which is 1 hour by default. Treat that hour as the upper limit and keep the lifetime short within it. Signing in with Claude is a Beta Service, so this behavior can change during the beta.